**Exercise: explain the 404 from your own logs**

Continue requests on a message thread (Claude Messages API, beta header `message-threads-2026-08-12`) send only new messages. When one fails with `thread_not_found`, the explanation has to come from what you logged. Name the likely cause for each entry.

*A. The continue request went out after `message_start`, while text was still streaming.*
The previous response hadn't finished generating. The `id` is visible early, but it should be used as `previous_message_id` only after `message_stop`.

*B. The last response ended midway through a tool call at `max_tokens`.*
The API delivered that turn without storing it. A turn written by a fallback model and an expired thread lead to the same error.

*C. On Claude Platform on AWS, a second worker signed with a different IAM role.*
All requests need credentials for the IAM role or IAM user that created the thread. More generally, keep the organization, workspace and user or service account constant, and keep using the same workspace key (legacy) if one created the thread.

*D. Just after a replay, the request carried a `tool_result` with `status: "running"`.*
With async tools, such a block or a later one for that call can trigger the error again, which doesn't prove a storage problem. Put it in the create request, which takes every result an unthreaded request takes.

*E. A Python service using the SDK thread helper logged a 404 followed by a create request nobody wrote.*
The helper replays once by itself, dropping earlier turns' `cache_control` breakpoints. That replay can contain a response that stopped with `schema_enforcement_failed`. The helper won't retry a continue request after a dropped stream.